The system card for Claude Fable 5.1 and Claude Mythos 5.1 is one document that serves both models. It reports their safety evaluations and the deployment decisions made for them. Claude Mythos 5.1 (model ID `claude-mythos-5-1`) is the same model as Claude Fable 5.1, offered only to organizations verified through Anthropic's verification programs, such as the Cyber Verification Program. Anthropic publishes the joint card at https://www.anthropic.com/claude-fable-5-1-mythos-5-1-system-card.